A subtitle-correction service has Claude edit caption files. Its main pipeline targets a Claude 4 model, while a separate batch job still targets an earlier one. A developer tidying the code wants a single constant for the file-editing tool's type.

One constant won't serve both. The text editor tool, a client tool whose schema Anthropic defines and the application executes, is model-keyed: the version depends on the model being targeted. `text_editor_20250728` is for Claude 4 and later models, and `text_editor_20250124` is for earlier models. In Python, with the service's own flag:

```python
editor_type = (
    "text_editor_20250728" if claude_4_or_later
    else "text_editor_20250124"
)
```

The main pipeline therefore sends the first type in its `tools` array and the batch job sends the second. Neither version needs a beta header on the Claude API.